**What kind of software the Claude Science desktop app is**

The Claude Science desktop app is client-side software. An organization installs it and runs it on computers that the organization controls, and Anthropic's part is to provide the Claude models that the app calls. This describes the standalone app, whose access ended on December 16, 2026 (January 8, 2027 for Enterprise); Claude Science is now in Claude.